**Claude Desktop is silently ignoring the Bedrock base URL from our bootstrap server. It lives on a different domain than the bootstrap endpoint. Related?**

Very likely. In Claude Desktop on 3P (third-party inference), `inferenceBedrockBaseUrl` is origin-pinned. A URL that arrives from a bootstrap server has to share the origin of `bootstrapUrl`; if it doesn't, Claude Desktop drops it. The restriction is lifted when `bootstrapOidc` is set. It also doesn't cover values set through an MDM profile, the local configuration file or the Enterprise Admin Console, so you can put a base URL on another origin in one of those places instead.